**We don't use Gmail or Microsoft 365 at my shop. If there's no inbox to read, does outreach-composer just guess at how I sound?**

No, it is told not to guess. The outreach-composer skill in Anthropic's Small Business plugin can build its voice profile, the record of how the owner writes, from other evidence. It can use logged emails and notes in HubSpot. It can use the owner's website and any published writing, which it rates as weaker but real evidence. It can also work from three pasted emails that the owner was happy with. With no sample at all, the skill tells Claude to say so and ask for three, because writing in a guessed voice produces exactly the generic copy the owner wants to avoid.